**Five permission letters for FHIR access**

Create, read, update, delete and search are the five actions that a SMART on FHIR scope can grant, each written as one letter: c, r, u, d and s. The letters follow a dot after the resource, which is a type such as Patient or Observation, or `*` for all types. A context of `patient`, `user` or `system` and a slash come first, giving `<context>/<resource>.<permissions>`. This format is SMART v2, which the `smart-auth.md` file in Anthropic's Claude for Healthcare plugin calls the current standard.